**Q: I figured a forecast was one API call with lat/long. Why does the MCP Ruby weather tool call twice, and why trim my coordinates?**

The first request only finds out where the forecast lives. `get_forecast` in the Model Context Protocol (MCP) tutorial's Ruby server asks the National Weather Service (NWS) `/points/{latitude},{longitude}` endpoint, reads the URL at `properties.forecast`, and then fetches that URL:

```ruby
points_data = make_nws_request(format("%s/points/%.4f,%.4f", NWS_API_BASE, latitude, longitude))
forecast_url = points_data.dig("properties", "forecast") if points_data.is_a?(Hash)
return error_response("Unable to fetch forecast data for this location.") unless forecast_url

forecast_data = make_nws_request(forecast_url)
```

`NWS_API_BASE` is `"https://api.weather.gov"`, `make_nws_request` is a helper returning parsed JSON or `nil`, and `error_response` builds a result marked as an error. The `%.4f` rounding is there because NWS redirects coordinates that have more than 4 decimal places.